Picture a platform whose first zero data retention (ZDR) request for a given customer, counting from February 1, 2027, goes out in March of that year. The March request is the point at which the customer must be eligible under Anthropic's criteria. This rule, which measures eligibility when an end customer is first served with ZDR on or after February 1, 2027, is the one Claude Platform sets for Claude Opus 5.6.